Doubling the estimate is the sizing rule for output room when Claude Opus 5.6 handles strict tool use or structured outputs. A developer who expects about 3,000 tokens of thinking and JSON combined allows about 6,000, since the tokens a response uses can exceed the tokens it returns. That figure goes in `max_tokens`, which Java and PHP write as `maxTokens` and C# and Go write as `MaxTokens`.